**Two things a Managed Agents client withholds after a denial**

Imagine a handler that answers every `agent.custom_tool_use` event it sees, replying with a short note when a call was refused. In Claude Managed Agents that handler is wrong. For a denied custom tool call, the client holds back both the execution and the reply. A refused request to cancel an order therefore leaves the order untouched, and the session receives no `user.custom_tool_result` from you for that call.